Marketing staff at a tea importer paste shortened links from supplier newsletters into a summarizing assistant. The app already passes each link along in the user's message, yet the agent still can't read some of those pages.

In self-hosted Claude Managed Agents, putting a URL in a user message is the remedy when `web_fetch`, the page-retrieval tool, reports `url_not_in_prior_context`. A fetch that keeps failing after that step calls for a second check: does the page redirect to another site?

The developer opens one of the short links in a browser and sees it land on the supplier's own domain, which confirms a redirect. The app should then send the final URL, the address where the redirect ends, in a user message in place of the short link.